Camel-to-snake-case conversion in the Anthropic Java SDK produces a tool's name from the simple name of its class. All letters end up lowercase, and the characters surrounding an uppercase letter determine whether an underscore is placed in front of it. Four class names show the results:

| Tool class | Tool name |
|---|---|
| `GetWeather` | `get_weather` |
| `ParseJSON` | `parse_json` |
| `MyJSONParser` | `my_json_parser` |
| `S3Upload` | `s3upload` |

A class annotated with `@JsonTypeName` gets the annotation's value as its name instead.